`(active)` beside the `Google Cloud` row of `ant auth status` confirms that the `ant` CLI is using its settings for Claude Models on Google Cloud (Anthropic managed). The check matters because an API key, an authentication token, a configuration profile, or Anthropic's federation variables can take precedence, so such competing settings should be left unset. When the project and workspace were given as flags, repeat those flags on the status command:

```bash
ant auth status \
  --google-cloud-project ... \
  --google-cloud-workspace-id ...
```